# Design note: limiting the credentials that PR Steward can reach

**Context.** PR Steward works on GitHub pull requests unattended, and it reads pull request text that other people write. That text could steer how it uses a credential. This note covers two routes by which credentials reach it.

**Credentials in a Claude Tag bundle.** To supply a credential such as a private package registry login, set up Claude Tag, create a bundle that holds the credential, and turn the bundle on for PR Steward. Limit each credential to the hosts and permissions that building and testing the code needs.

The **PR Steward** switch on a bundle is broad. It applies to all of the bundle's credentials and to each pull request that PR Steward works on across the organization. A bundle that holds more than PR Steward needs should therefore stay off. Create a bundle that contains the needed credential alone, and turn on PR Steward for that one.

**GitHub credentials on a self-hosted runner.** PR Steward's limits on approvals and merges are described for Anthropic-hosted sessions only. A self-hosted environment differs in two ways:

* Claude can reach GitHub directly with any GitHub credential that a session can read. Anthropic's service has no way to refuse an approval made that way, and GitHub can count it toward the approvals that a branch requires.
* Where the runner lacks Anthropic-managed git, PR Steward pushes with the git credentials of the runner itself.

**Decision.** Before selecting a self-hosted environment for PR Steward, list the GitHub credentials that a session on the runner can read, and treat each as one that Claude can use.